**Design instructions in a program toolkit prompt**

A prompt asking Claude for a program toolkit in Excel can set the design quality as well as the content. Claude Academy's example request ends this way: "Make this consulting-grade with premium formatting, sophisticated design, and advanced Excel features. Use a professional color scheme—avoid default Excel colors." These lines follow the description of the program and the list of planning components that the workbook should contain.